**Questions and answers on routes, areas and accounts in Badger Maps (Standard)**

*Where is Badger Maps (Standard) found for Claude?*
It appears in the Claude marketplace on claude.com with an "Add to Claude" option. The listing describes Badger Maps as "the #1 field sales platform."

*Which of its tools deal with routes?*
Four tools carry "route" in their names: `create_route`, `update_route`, `get_route` and `list_routes`.

*What is available for check-ins?*
Three tools are listed, which are `create_checkin`, `update_checkin` and `get_checkins`.

*How many tools concern accounts, and what are they?*
There are ten. Six are named for retrieval: `get_account`, `get_account_brief`, `get_account_by_external_id`, `get_accounts_in_area`, `list_accounts` and `search_accounts`. The other four are named for making changes: `create_account`, `update_account`, `update_account_address` and `delete_account`. Two of the ten refer to location in their names, `get_accounts_in_area` and `update_account_address`.

*Does Badger Maps describe using a rep's routes to set up meetings?*
Yes. The listing describes Automated Scheduling Emails, a feature of Badger AI, which is the AI layer of the Badger Maps platform. According to Badger Maps, Badger AI analyzes a rep's routes before the rep leaves for the field and sends targeted email blasts to prospects in the areas on those routes. The intended result is that meetings are already being set up around the rep's existing schedule by the time the rep is on the road.